`zoomSdk.config()` is the first Zoom Apps SDK call in the basic setup that the Zoom plugin's "App Instance Communication" example (in Anthropic's knowledge-work-plugins repository) uses for messaging between a Zoom App's main client and meeting instances. After importing the SDK from `@zoom/appssdk`, the example lists four capabilities and sets the version to `'0.16'`:

```javascript
import zoomSdk from '@zoom/appssdk';

await zoomSdk.config({
  capabilities: ['connect', 'postMessage', 'onConnect', 'onMessage'],
  version: '0.16'
});
```